On a Monday morning, a hospital's IT administrator notices the word "deprecated" next to a call that her nightly job depends on. The job fetches the connection token of an MCP tunnel, and she wonders whether it will fail tonight.

The call is the Claude Admin API's Reveal Tunnel Token endpoint, `POST /v1/organizations/tunnels/{tunnel_id}/reveal_token`. Existing integrations like hers continue to work during the migration window, using the `anthropic-beta: mcp-tunnels-2026-05-19` header and the `org:manage_tunnels` scope. Deprecation alone does not force her to change either value today.

The reprieve has a limit: the endpoint will be removed after that window. She can leave the job running while she schedules the move to `/v1/tunnels` on the Claude API, which uses the `mcp-tunnels-2026-06-22` beta header and a WIF token with the `workspace:manage_tunnels` scope.